The daily Security posture check has a stated limit in the Compliance API: it cannot detect a missing activity for an attestation that the response leaves out on an automatic control. The check compares activities in your SIEM store with the endpoint's current results, and here the results offer either no sign of the attestation or only the `status` `failed`, which resembles what the automatic check gives.